On a fresh laptop, Devon, a data engineer, added the Claude Code plugin to PyCharm, restarted the editor, and expected the assistant to start. It didn't launch, and he assumed the download was broken.

Only half of the setup was in place. The Claude Code plugin for JetBrains IDEs ships without a copy of the Claude Code CLI, the command-line program started with `claude`. The plugin's job is to run that `claude` command inside the IDE's integrated terminal and connect to it. Two installations are therefore required: the CLI, following the Claude Code quickstart, and the plugin from the JetBrains Marketplace. When `claude` isn't on the PATH, the plugin displays a "Cannot launch Claude Code" notification. Once Devon installs the CLI, the plugin in PyCharm has a command to run.